Tomás looks after Microsoft 365 for a retail chain and has collected the connection details for putting Claude in Excel. He isn't sure which settings belong in the file everyone receives and which should be set person by person.

Step 3 of the `claude-for-msft-365-install` setup wizard tells Claude to ask him concrete questions rather than make him do the mapping. For a gateway: is there one URL for everyone, and one token or a token per user? For Vertex: is the project the same for everyone, and is the region, or do some users need a different one for data residency? For Bedrock: is there one role, or team-specific roles?

If nothing varies, every value goes in the manifest and per-user config (Step 5) is skipped. If something is unique per user, such as a gateway token, that key goes to Step 5 and the rest goes in the manifest.